`*net.OpError` wrapped inside a `*url.Error` is one form a transport-level failure takes in the Claude API Go SDK. Such an error is not an `*anthropic.Error`, the type reserved for non-2xx API responses, so `errors.As` returns false and execution moves to `else`.

```go
if err != nil {
    var apierr *anthropic.Error
    if errors.As(err, &apierr) {
        // API error response
    } else {
        // *url.Error wrapping *net.OpError, etc.
    }
}
```